**Isn't a bug-free eval automatically a useful one? We've audited ours for a Claude API extraction pipeline from top to bottom.**

No. An eval can pass every check on task design, harness design, metrics hygiene and grader design and still be useless for your decision. It also needs resolution, meaning enough signal to detect the effect you care about. To test that, compute the noise floor from the baseline run: the half-width of the paired-difference 95% CI on your target metric. Compare it with the headroom (ceiling minus baseline) and with the smallest improvement you would ship on. If the noise floor exceeds either one, a correct eval still cannot show you the change you are after.